**After all our Claude API latency testing on the eval, the setup we already run came out on top. What do I even report?**

Check that it won both results. A measured latency-optimization search picks two: the fastest eligible configuration costing no more per task than today, and the fastest eligible one within your cost limit. Eligible means it clears the quality bar, holds any limit on a second wait and stays within the cost limit. When the baseline, your current setup, is both results, the finding is "no changes recommended". The report still lists any levers not tried, configurations not run and combinations not crossed, each with its expected size and the cost to test it.